**Q: Compare the options for me: what does each moderation approach demand when our customers post in many languages?**

Traditional ML typically requires either a separate model or an extensive translation process for each supported language. Human moderation means hiring a workforce fluent in every language you support. Claude's multilingual capabilities let it classify content in various languages with neither separate models nor extensive translation, which streamlines moderation for a global customer base. Needing multilingual support without maintaining separate models is a key indicator for using an LLM such as Claude in place of a traditional ML or rules-based approach.